# Four tables compared: the `/status-report` template

The status-report skill in Anthropic's Operations plugin (repository anthropics/knowledge-work-plugins) gives Claude a Markdown template with four tables. Each one answers a different question for the reader and has its own columns.

| Table | One row describes | Columns |
|---|---|---|
| Key Metrics | a KPI (key performance indicator) | Metric, Target, Actual, Trend, Status |
| In Progress | a work item | Item, Owner, Status, ETA, Notes |
| Risks and Issues | a risk or issue | Risk/Issue, Impact, Mitigation, Owner |
| Decisions Needed | a decision | Decision, Context, Deadline, Recommended Action |

Key Metrics and In Progress both have a Status column, but the template fills them differently. In Key Metrics the status is a color, green, yellow or red, and it sits beside a trend of up, down or flat. In Progress leaves the status as a general placeholder next to an ETA and notes.

Ownership appears in two tables. In Progress names the person who owns each item, and Risks and Issues names who owns each risk, alongside its impact and the mitigation, which the template glosses as "What we're doing." For risk matrix frameworks and severity definitions, the status-report skill directs readers to a separate skill, risk-assessment.

Decisions Needed has no owner column. Its Context column is glossed as "Why it matters," its Deadline as "When," and its Recommended Action as "What I recommend." That layout matches one of the skill's tips, "Make decisions easy," which advises giving context and a recommendation for every decision that is needed.